Sensitivity label blocking, the Claude Enterprise feature that filters out files and email with blocked Microsoft Purview labels on a best-effort basis, isn't available to some organizations. Those that have enabled HIPAA are among them. Anthropic's Help Center article on the feature covers three topics: setup, what isn't checked, and who can't use it.